Saga — Project Tracker for AI Agents is a plugin listed in the Claude marketplace. Its listing calls it "a Jira-like project tracker MCP server for AI agents," which means it supplies project-tracking tools for an AI agent to call. According to the same listing, Saga is backed by SQLite, is scoped to one project at a time, and has a full hierarchy of work items along with activity logging. The stated aim of this design is that LLMs never lose track.